**How the Slack workspace resource reports where a setting comes from**

The Anthropic Terraform provider, which is in public beta, includes a resource named `anthropic_beta_claude_tag_slack_workspace`. It represents a Slack workspace that an organization has connected, either itself or through its Slack Enterprise Grid. Alongside the configurable `settings`, the resource has a `sources` schema whose attributes are read-only and report the settings level that each setting comes from.

Two of these attributes are `sources.environment_id` and `sources.guest_policy`. The first concerns the environment that Claude's sessions run in, and the second concerns what Claude does in a channel while a Slack guest is in it. Both blocks are built from the same six read-only nested attributes, one for each level:

- `default`
- `slack_channel`
- `slack_default`
- `slack_grid_channel`
- `slack_parent_channel`
- `slack_workspace`

The six levels fall into two groups. The four channel and workspace levels carry identifiers that name a particular channel or workspace. The other two carry none. Under `environment_id` and `guest_policy`, `default` lists no nested attributes, and `slack_default` lists none under `enabled`, `environment_id` or `guest_policy`.

The workspace level is a simple case of the first group. At `sources.environment_id.slack_workspace` there is a single read-only string, `slack_workspace_id`, which is the workspace's identifier and begins with `slws_`. The `enabled` setting, which controls whether Claude is on, has the same shape: `sources.enabled.slack_workspace` also exposes `slack_workspace_id` with the `slws_` prefix.